While taking over a colleague's older Python project, Yuki finds `"Task"` in the list of allowed tools. The newer examples she has been reading use a different word in the same place, and she wonders whether these are two tools and whether an upgrade will break the delegation.

They are one tool. The Claude Agent SDK's Agent tool, which lets an agent delegate specialized work to subagents, was named `Task` before claude-agent-sdk 0.2. The old name `Task` is still accepted, so the inherited code can keep it. For code on version 0.2 or later, Yuki can use the current name:

```python
ClaudeAgentOptions(allowed_tools=["Agent"])
```

When she meets `Task` in older code or activity output and `Agent` in newer code, both refer to the tool that invokes subagents.